A tech lead, Gareth, wants to leave housekeeping notes for teammates in the project's CLAUDE.md, such as a reminder to review a paragraph after the next release. He has kept these in a separate file so Claude Code wouldn't treat them as instructions.

HTML comments now suit this purpose. Claude Code 2.1.72, released on March 10, 2026, changed CLAUDE.md handling so that HTML comments are hidden from Claude when the file is auto-injected, meaning supplied to Claude automatically:

```
Run the test suite before committing.
<!-- Review this paragraph after the next release. -->
```

Claude receives the first line and not the comment. The hiding applies only to auto-injection: when Claude opens the file with the Read tool, the comments remain visible to it.